Oscar builds an internal help desk on Managed Agents and wants to tie every stretch of agent work to the call that set it off. He planned to match timestamps by hand.

OpenTelemetry parent links from the Claude API already do this. Each turn, the agent's work on a session thread for one trigger, has an `anthropic.session.turn` span. When a request starts the turn, that request's span is the parent:

| What starts the turn | Parent span |
| --- | --- |
| Creating a session with `initial_events` | `anthropic.sessions.create` |
| A sent event, such as `user.message` | `anthropic.sessions.events.send` |
| Raising or removing the session budget | `anthropic.sessions.update` |

Help desk users often type several messages in quick succession. If a turn reads several messages, its parent is the span for the first message's request, so Oscar should look under that request for the turn.